**Q: I'd like Claude to use PowerShell only, so I denied Bash in Claude Code's permissions. Now it won't run PowerShell either. Aren't those separate tools?**

Denying one affects the other here. In Claude Code's permissions, denying Bash also turns off the PowerShell tool, which leaves Claude with neither. Claude Code flags this outcome with a configuration warning:

```
Denying Bash also turns off the PowerShell tool, so Claude has neither
```

A deny on Bash therefore can't serve as a way to steer Claude toward PowerShell. As long as Bash is denied, expect both tools to be unavailable. This applies in the Claude Code CLI, the Desktop app and cloud sessions, which all wrap the same CLI.